**Q: Plan: run a regex over the Anthropic TypeScript SDK's log lines to feed a usage dashboard. Any reason not to?**

Yes. Every log message from `@anthropic-ai/sdk` is intended for debugging only, and both the format and the content of those messages may change between releases. A pattern that matches today could stop matching after an upgrade.

Take the numbers from the response object instead. The `usage` property reports the exact token usage for a request, and `_request_id` on the top-level object holds the value of the `request-id` header:

```typescript
const message = await client.messages.create({
  max_tokens: 1024,
  messages: [{ role: "user", content: "Hello, Claude" }],
  model: "claude-opus-5-6"
});
console.log(message.usage);
console.log(message._request_id);
```

Keep the SDK's logs for a person reading them while diagnosing a problem.